**Where does the tabular-review skill pick up my team's thresholds and formatting preferences? Do I have to restate them every run?**

They come from your practice profile. The `tabular-review` skill in the `corporate-legal` plugin (Anthropic's `anthropics/claude-for-legal` repository) tells Claude to load this file for diligence structure, materiality thresholds and house format preferences:

```
~/.claude/plugins/config/claude-for-legal/corporate-legal/CLAUDE.md
```

Two more files are loaded when they apply. When the work concerns a specific deal, Claude also reads the deal's context file:

```
~/.claude/plugins/config/claude-for-legal/corporate-legal/deals/[code]/deal-context.md
```

And if the user already has a schema file, `.review-schema.yaml`, which defines the review's typed columns, Claude loads that as well.